A sports agency's internal tool should answer questions like "which player contracts mention image rights?" Its developer has the contracts as text and no plan for choosing among them.

Summary indexed documents, an advanced retrieval-augmented generation (RAG) approach, does this in two steps. First, Claude generates a concise summary of each document in the corpus. Second, Claude ranks each summary's relevance to the query. In this Python sketch, `client` is an existing Claude API client, `contracts` is a list of texts, `query` is the question, and the prompts are illustrative:

```python
def ask(prompt):
    response = client.messages.create(
        model="claude-opus-5-6",
        max_tokens=16000,
        messages=[{"role": "user", "content": prompt}],
    )
    return next(block.text for block in response.content if block.type == "text")

# Step 1: one concise summary per document
summaries = [ask(f"Summarize this contract concisely:\n{c}") for c in contracts]

# Step 2: rank the summaries against the query
numbered = "\n".join(f"{i}: {s}" for i, s in enumerate(summaries))
ranking = ask(f"Rank these summaries by relevance to the query.\nQuery: {query}\n{numbered}")
```

This approach uses less context than traditional RAG methods.